Two reports land on a clinic marketing director's desk for the same appointment bookings. One credits every booking to the final thing the person clicked, and the other credits whatever introduced the person to the clinic.

These are the last-touch and first-touch attribution models, attribution being the assignment of credit for a conversion to marketing touchpoints. According to the performance-report skill in Anthropic's marketing plugin, last touch gives 100% credit to the last interaction before conversion. It is best for understanding final conversion triggers, and it ignores awareness and nurture. First touch gives 100% credit to the first interaction. It is best for understanding top-of-funnel effectiveness, and it ignores nurture and conversion drivers.

The director can read the first report for what closes bookings and the second for what brings people in. Neither one accounts for the nurture in between.